**Q: OpenShell quickstart, Claude Managed Agents. How do I give the agent another directory, and which paths can't I lock down?**

Add the path to `read_only` or `read_write` in `policy.yaml`, the policy that NVIDIA OpenShell enforces around the agent's sandbox. Two entries need care: `/dev/ptmx` and `/dev/pts` must stay writable, because every bash call fails otherwise. As the quickstart ships, the sandbox can write files only under `/workspace` and `/tmp`.

The edit reaches new sandboxes only, so create a new session afterwards. The `on-work.sh` script reads `policy.yaml` when it creates a sandbox, and no command changes `filesystem_policy` on a sandbox that has already started.